# Design note: per-group activity views on the Get Activity Summaries endpoint

**Goal.** A dashboard shows Claude activity per team using `GET /v1/organizations/analytics/summaries`, a Claude API endpoint for Claude Enterprise organizations that needs an API key with the `read:analytics` scope. Teams map to RBAC (role-based access control) groups.

**Request shape.** Filters are written as `dimension:value`, and `rbac_group_id` is the only supported dimension:

```http
GET /v1/organizations/analytics/summaries?starting_date=2026-02-01&filter[]=rbac_group_id:{id}
```

The `{id}` may be the tagged form (`rbac_group_...`, as emitted in responses and by the spend-limits API) or a bare group UUID. Repeating `filter[]` ORs the groups together, with a maximum of 100 entries. Since that scopes one day series to members of the matching groups, side-by-side team views use one request per group.

**Attribution.** A filtered series is re-aggregated from member-level activity. A user matches on a given UTC day if they held the group at any point during that day, which is called time-of-usage attribution. Someone who left the group at midday still matches for that day.

**Panels to hide.** Scoped rows return null for `assigned_seat_count`, `pending_invite_count` and the daily, weekly and monthly adoption rates, because seats and invites are tracked org-wide. Group views show active user counts instead of percentages.

**A window that shifts.** `chat_cowork_unified_monthly_active_user_count` normally uses a 28-day rolling window, but it uses 30 days when the request filters by `rbac_group_id`. The dashboard labels the window on each view so that org-wide and group figures are not read as like for like. That field and its siblings `chat_cowork_unified_daily_active_user_count` and `chat_cowork_unified_weekly_active_user_count` (7 days) are omitted where Chat and Cowork unified is not available.